**How to make Claude Opus 4.8 respond more briefly and directly**

Two behaviors are worth examining when Claude Opus 4.8 says or thinks more than a product needs: the length of its replies and how often it thinks. Both respond to prompting.

**1. Understand the baseline.** Claude Opus 4.8 has no fixed default verbosity. It estimates how complex a task is and sizes the reply to match, so a simple lookup usually gets a shorter answer and open-ended analysis gets a much longer one. A product built around a particular style or length might need its prompts tuned.

**2. Ask for concision.** An instruction like this one reduces verbosity:

```text
Provide concise, focused responses. Skip non-essential context, and keep examples minimal.
```

**3. Target specific habits.** If you notice a pattern such as over-explaining, add instructions for it. Showing the model a positive example of the concision you want tends to work better than negative examples or a list of things to avoid.

**4. Steer adaptive thinking.** Thinking on Claude Opus 4.8 is active only when the Claude API request sets `thinking: {type: "adaptive"}`. If it then triggers too often, as can occur with large or complex system prompts, add guidance:

```text
Thinking adds latency and should only be used when it will meaningfully improve answer quality — typically for problems that require multistep reasoning. When in doubt, respond directly.
```

**5. Measure.** Check what each prompting change does to performance.